**Q: Judging by its name, `reference/adapt-prior-model.md` edits my original Fusion model in place and then rolls it back, correct?**

That is mistaken. The `design-space-explore` skill in the Claude for Manufacturing plugin never modifies the base model, meaning the existing model the engineer has open in Autodesk Fusion. The skill loads `reference/adapt-prior-model.md` at Steps 4 and 7, and the procedure runs in this order: open the base, save it as new, apply the changes, and confirm that the base is untouched. Variants end up as new documents or clearly-named configurations of the base. Because the original is never changed, there is nothing on it to approve or roll back.